A user who passes a path to a Cargo.toml, go.mod, Gemfile, pom.xml, package.json, requirements.txt or SBOM has already signaled that the review covers a dependency list, and Claude is instructed to infer that from the file. With no path, Claude asks, choosing among three scopes: a dependency list, one library, or the team's own outbound code being readied for open-sourcing. This scoping step belongs to `oss-review`, the license compliance skill in Anthropic's `ip-legal` plugin from claude-for-legal.